**Q: Our Google Cloud organization has domain-restricted sharing turned on. Will that matter when we set up Enterprise Frontier Safeguards for our customers?**

It can. Domain-restricted sharing can block the setup of Enterprise Frontier Safeguards (EFS, in beta, called Preview by Google Cloud) on Claude Models on Google Cloud (Google managed), and so can VPC Service Controls. A platform that uses either one should talk to its Anthropic account team first, before starting setup. Your Google Cloud account team can help as well.

If VPC Service Controls is also in place, plan for one specific change: the perimeter has to allow the EFS service accounts, which are listed in `cms-setup/accounts.tf` in the EFS Terraform module.